**Which tools in the dbt plugin for Claude deal with metrics and dimensions?**

Seven tools in the dbt plugin from the Claude marketplace fall into that group. Three have metrics in their names: `list_metrics`, `query_metrics` and `get_metrics_compiled_sql`. Two are named for dimensions: `get_dimensions` and `get_dimension_values`. The remaining two are `get_entities` and `list_saved_queries`. The plugin's marketplace listing names querying metrics from the dbt semantic layer as one of the things you can do from Claude, alongside browsing models, sources and lineage and triggering jobs on the dbt platform.